**Q: So my datasets live on the lab's mapped network drive, plus some on a USB stick, and the Claude Science desktop app on Windows won't let me grant either folder. Am I doing something wrong?**

You've hit a limit of the Windows app. Claude Science can be granted only folders on local NTFS or ReFS drives. It can't be granted network shares, mapped network drives, FAT or exFAT drives (which include many USB sticks and memory cards), or a whole drive such as `D:\`. Copy the files to a local folder, or attach them in the chat.

The standalone Claude Science desktop app has closed, too: access ended on December 16, 2026 (January 8, 2027 for Enterprise), and Claude Science is now in Claude.